Archiving a session in the Claude Code CLI hides it from the session picker, the interactive list of saved conversations that opens with `/resume` or with `claude --resume` and no arguments. Highlight the session and press `Ctrl+E` to archive it. The shortcut is available only when `ctrl+e` appears in the picker's keyboard hints. An archived session can be restored: press `Ctrl+S` so that archived sessions are shown, highlight the one you want, and press `Ctrl+E` again.